`children[]` is the list of sub-transactions in a TRES Finance transaction result, and each entry stands for one individual token movement. The `tres-tx-story` skill in the TRES Finance plugin for Claude Code reads several fields from every entry: `asset.assetClass.symbol` for the token symbol (ETH or USDC, for instance), `amount` for the quantity moved, `fiatValue` for the USD equivalent, `belongsTo.name` for the internal wallet, `sender.identifier` and `recipient.identifier` for the counterparties, and `type` for values such as GAS or TOKEN_TRANSFER.